Is `search-results-2025-06-09` still needed to get source-attributed citations in a retrieval-augmented generation (RAG) application? On the Claude API and on Vertex AI it stopped being required on August 8, 2025. That was the day the feature it had enabled, search result content blocks, moved out of beta on those two platforms.